**A 400 with nothing to switch on**

An error handler that branches on `error_code` can receive a 400 from a threaded Claude Messages API call and find no code at all. Check the shape of the request in that case. Did it say `"type": "continue"` but leave out `previous_message_id`? Did it resend `system` or `tools`, which a continue request must omit? Either mistake produces a 400 without an `error_code` in message threads, the beta enabled by `message-threads-2026-08-12`, unlike coded failures such as `thread_already_continued`.